**Can I just spin up a replacement session and ignore the broken one?**

*Mid-run, the Messages API refused async tools for my thread's model. I was going to create a new Managed Agents session and walk away from the old one. Any step before that?*

Yes: interrupt the agent first, which ends its open scripts. In Claude Managed Agents (beta, header `managed-agents-2026-04-01`), this refusal appears on the stream as `model_request_failed_error`, and it can apply to the thread's model or to your organization. After the interrupt, create the new session. Since the model is your cause, you can choose a model that supports async tools or go without them. For an organization-level refusal, create the session without async tools, by omitting the field or sending:

```json
"async_tools": {"type": "disabled"}
```